**Q: Okay, I've got a memory store created through the Anthropic Go SDK. How do I work with the entries inside it? I'm unsure whether to pass the store's ID or the entry's ID.**

Those entries are memories, and the beta sub-service `client.Beta.MemoryStores.Memories` manages them with `New`, `Get`, `Update`, `List` and `Delete`. Which ID you pass depends on the method.

`New` and `List` act on the collection, so they take `memoryStoreID`. `New` sends POST /v1/memory_stores/{memory_store_id}/memories, and `List` sends GET on the same path. `Get`, `Update` and `Delete` target one memory, so they take `memoryID` plus a params struct.

```go
var newParams anthropic.BetaMemoryStoreMemoryNewParams // fill in
mem, err := client.Beta.MemoryStores.Memories.New(ctx, memoryStoreID, newParams)

var getParams anthropic.BetaMemoryStoreMemoryGetParams // fill in
got, err := client.Beta.MemoryStores.Memories.Get(ctx, memoryID, getParams)
```